During the lunch rush, the point-of-sale provider behind a food-truck ordering assistant starts throttling traffic, and several owners' logins fail to renew at once. The developer has to choose between messaging every owner and letting the backend handle it quietly.

In Claude Managed Agents (beta), those logins are `mcp_oauth` credentials kept in vaults, one collection of credentials per end user. Calling `POST /v1/vaults/{vault_id}/credentials/{credential_id}/mcp_oauth_validate` for each one returns a top-level `status` that settles the question.

When it comes back as `unknown`, the error was transient: a 5xx response, a 429, or a network failure. The correct move is to wait and retry. When it comes back as `valid`, the token works and nothing needs to be done. Of the three statuses, `invalid` is the one that calls for asking the owner to re-authorize.